**Stub return shapes in Claude Code mod tests**

A stub, the hook that answers in Claude Code's place during a mod test, returns one of two shapes. For a mods API call, it returns an object whose `value` field holds what the call resolves to inside the mod. For one of Claude Code's events, such as `turn.step` or `tool.call`, it returns that event's own result.

```typescript
on('store.get', () => ({ value: 7 }))     // $.store.get resolves to 7
on('tool.call', () => ({ result: 'ok' })) // the event's own result
```

`$.session.send` and `$.prompt.fill` are exceptions to watch: their stubs return the event's result as well.